**One path prefix, two kinds of access**

A seismology teaching lab routes all API traffic through a small gateway that picks an identity by URL. Anything containing `/work` goes out under a read-only identity. Queue charts load fine, yet the lab's own job runner gets HTTP 403.

Claude Models on Google Cloud (Anthropic managed) divides an environment's work routes, all under `/v1/environments/{environment_id}`, between two IAM permissions:

| Permission | Routes |
| --- | --- |
| `environments.get` | `GET /work`, `GET /work/stats`, `GET /work/{work_id}` |
| `environments.processWork` | `GET /work/poll`, `POST /work/{work_id}`, and `POST` to `/work/{work_id}/ack`, `/work/{work_id}/heartbeat` and `/work/{work_id}/stop` |

`roles/claude.viewer` has the first permission, which explains the working charts. The second is separate from `environments.update` and is held only by `roles/claude.user` and `roles/claude.admin`. The gateway must send polling and the four `POST` routes under an identity with one of those roles. Splitting by method alone would misroute `GET /work/poll`.